A procurement specialist at a university press has been told that the organization might be able to buy a partner's Claude-powered software with money already committed to Anthropic. Before she drafts any paperwork, she needs to know whether her organization qualifies.

Buying through Claude Marketplace, where Anthropic lists its partners' Claude-powered products, is in limited preview, and it depends on eligibility. There are two ways to check. She can select "Request to buy" on Claude Marketplace, or she can contact her organization's Anthropic account team. If the organization is eligible, its purchases count toward a portion of its Anthropic commitment. The account team can also say what qualifies when an eligible organization wants to expand or upgrade through Claude Marketplace.